**Issuer, service account and rule: the Anthropic half of EKS federation**

A federation issuer, a service account and a federation rule make up the Anthropic-side configuration of Workload Identity Federation for an EKS workload calling the Claude API. The Claude Console creates all three through a wizard: open the Workload identity page at `platform.claude.com/keys/workload-identity`, click **Connect workload**, and select the **AWS** tile. It registers the issuer, creates the service account, and creates the rule. The same values can instead be sent to the Admin API.